**I added `inferenceGatewayOidc.clientId` as its own key in our profile, the way I'd set a nested property anywhere else. Claude Desktop ignores it. Bug?**

It isn't a bug. Claude Desktop on third-party (3P) never reads separate keys with dotted names, and `inferenceGatewayOidc.clientId` is one of those. `inferenceGatewayOidc` is a single key, and its value is a whole JSON document containing all of its fields.

Other array- and object-typed keys work the same way, including `inferenceModels`, `managedMcpServers`, `allowedEgressHosts`, and `otlpHeaders`. Remove the dotted entry, set one key named `inferenceGatewayOidc`, and give it a complete JSON object with the fields its configuration reference entry lists. A JSON string is the encoding that works on every platform.